`BetaConnectorRBACRole` is the object type in the `data` array returned by the List Connector RBAC Roles endpoint of the Claude Connectors API (beta, Claude Enterprise only). It has five fields. `type` is always `connector_rbac_role`. `connector_id` is the Connector's tagged ID with the `mcpsrv_` prefix. `rbac_role_id` is the role's tagged ID with the `rbac_role_` prefix, as the RBAC Roles endpoints list it. `permission` and `granted_via` complete the object.

```json
{
  "connector_id": "connector_id",
  "granted_via": "all_connectors",
  "permission": "allow",
  "rbac_role_id": "rbac_role_id",
  "type": "connector_rbac_role"
}
```